Permission policies in self-hosted Claude Managed Agents decide each tool call before it runs, so they stop only the calls they don't allow. When a call is permitted, it goes through even if the result is harmful. Take an agent that reads a support ticket instructing it to send your customer list to an outside address: if the policy allows that tool call, nothing blocks the agent. Risk detection covers this gap by telling you when an agent on your self-hosted server does something risky.